**`starting_at`, `ending_at`, and `group` in Claude for Government Analytics API rows**

`starting_at` and `ending_at` appear on every row returned by the Analytics API, the beta, read-only HTTP API that reports a Claude for Government organization's token usage and estimated cost. Together they give the period that the row covers, in UTC. The row's `group` object says what the row is split by. A field in `group` is `null` in two cases: the request doesn't group by that field, or the usage has no value for it. This shortened row comes from a request with `group_by[]=model`:

```json
{
  "starting_at": "2026-10-31T00:00:00Z",
  "ending_at": "2026-11-07T00:00:00Z",
  "group": {
    "product": null,
    "model": "claude-sonnet-5-5",
    "actor": null
  }
}
```